**True or false: what Anthropic does and sees on a Claude Enterprise MCP tunnel**

**"Anthropic sends an email if the tunnel's certificate authority changes."**
False. No email goes out for a certificate authority (CA) change, so the organization has to look out for any CA that it didn't add.

**"Anthropic checks the proxy's certificate before it sends a request."**
True. Validating the server certificate against the organization's CA before sending requests to the proxy is one of Anthropic's duties. The other two are restricting tunnel access so that only Anthropic can send requests, and sending Claude's requests only to tunnels that the organization owns.

**"Route names stay inside the network."**
False. On connecting, the tunnel client reports the names given to the routes, for example `docs`. It also reports the tunnel ID and the versions of the tunnel client and the proxy. A Helm deployment adds the chart version.

**"A customer-managed encryption key covers everything stored about the tunnel."**
False. The customer's key encrypts the tunnel names and CA certificates that are added while that key is active. Token names, certificate fingerprints, and connector URLs are encrypted with Anthropic's key.

**"A CA certificate and its fingerprint are encrypted with the same key."**
False for an organization that uses customer-managed keys. A CA certificate added while the customer's key is active falls under that key, and the fingerprint falls under Anthropic's key.